Rafael, a data engineer, works with Claude on Google Cloud (Anthropic managed) and has the `gcloud` command-line tool installed on his laptop. He wants to remove a vault from an abandoned experiment and is unsure what to place after `Bearer` in the authorization header, since he was never given an Anthropic API key.

Anthropic's curl example of Delete a Vault (beta) for this platform fills that spot with a Google access token. The token is produced inline by `gcloud auth application-default print-access-token`, and the shell substitutes its output into the header:

```bash
curl https://claude.googleapis.com/v1/projects/$ANTHROPIC_GOOGLE_CLOUD_PROJECT/locations/global/workspaces/$ANTHROPIC_GOOGLE_CLOUD_WORKSPACE_ID/invoke/v1/vaults/$VAULT_ID \
    -X DELETE \
    -H 'anthropic-version: 2026-10-21' \
    -H 'anthropic-beta: managed-agents-2026-04-01' \
    -H "Authorization: Bearer $(gcloud auth application-default print-access-token)"
```

The header has the same `Authorization: Bearer` form as on `api.anthropic.com`, where it holds `$ANTHROPIC_API_KEY`. Rafael sets his project, workspace ID and `vlt_...` vault ID, then runs the command.